**Q: A colleague says pinging the cache is always cheaper than paying for the 1-hour duration. We run Claude Sonnet 5 and Claude Opus 5. Should we build that?**

On those two models, use the 1-hour cache duration instead. Anthropic measured keep-alive requests, sent with `max_tokens: 1` to refresh the 5-minute prompt cache, against the 1-hour setting on a triage job. On Claude Sonnet 5, keep-alives cost 7.7% less with 5% of turns paused and about the same with 10% paused. On Claude Opus 5, no difference could be measured at either share. When a pause of 6 minutes or longer came before every turn, keep-alives were the more expensive option on both models.